A ruleset, in the Claude Cookbook guide "Content policy enforcement with Claude" (published August 13, 2026), is the JSON document of deterministic rules that Claude compiles from a written content policy. The guide treats rulesets as versioned artifacts. When a policy team supplies a new rule as one plain-English sentence, the compiled result is appended to form a new ruleset version. The existing ruleset is never edited in place.